**Our team is split: some of us use Macs, a few run Linux, and I'm on Windows. I assumed Claude Code was a Mac-and-Linux tool. Is that so?**

No, Windows is supported too. Claude Code works on macOS, Linux, and Windows, so everyone on a team with that mix of operating systems can use it. Anthropic publishes full system requirements separately, and those are worth checking for each machine. Each person downloads Claude Code and signs in with Claude credentials or, for a Claude Console account, with Console credentials.